A teacher reviewing a colleague's worksheet wants to cross out a sentence, box a diagram, draw an arrow, leave a comment and label the sheet a draft. The view-pdf skill in Anthropic's pdf-viewer plugin supports ten annotation types that cover these marks. `highlight`, `underline` and `strikethrough` are placed with `rects`. `note` is a sticky-note comment and `freetext` is visible text on the page; both use `x`, `y` and `content`. `rectangle` and `circle` use `x`, `y`, `width` and `height`. `line` uses `x1`, `y1`, `x2` and `y2` for lines and arrows. `stamp` uses `x`, `y` and `label`, with optional `color` and `rotation`, for labels such as APPROVED, DRAFT or CONFIDENTIAL. The tenth type is `image`. Her list maps to `strikethrough`, `rectangle`, `line`, `note` and `stamp`.